A DevOps engineer keeps runbooks in a Git repository and pushes them to a Claude API memory store (beta). His pipeline already has the previous text of each runbook on disk, yet it makes an extra read before each guarded write just to learn the stored hash.

That read can go. The memory store server applies no content normalization, so a memory's `content_sha256` is simply the SHA-256 of its UTF-8 content bytes, and a client can compute it locally. He hashes the text he expects to be stored and places the result in the `precondition` of the Update a Memory request body:

```python
import hashlib

body = {
    "content": new_text,
    "precondition": {
        "type": "content_sha256",
        "content_sha256": hashlib.sha256(old_text.encode("utf-8")).hexdigest(),
    },
}
```

If the stored memory no longer matches that hash, the request fails with HTTP status 409.